# How instruction files reach the model: `prompt.context` and agents-md

In Claude Code, a mod is a plugin whose behaviour lives in a hooks module, a set of functions attached to the engine's events. The agents-md mod, which treats `AGENTS.md` as project instructions, does not write any prompt text of its own. It edits a list, and the engine does the rest.

The list arrives through the `prompt.context` event. This event hands a hook the instruction files behind `claudeMd`, in load order, each in this shape:

```
{ path, kind, content, parent? }
```

The `kind` is one of `managed`, `user`, `project`, `local` or `memory`. A hook answers with the list changed. From the answered files the engine renders `claudeMd`, supplying its own preamble and framing, and it announces the files by name.

The kind matters for what happens afterwards. Some agents omit project instructions: Explore, Plan, and any custom agent with `omitClaudeMd`. For these the engine retains the `managed` entries and nothing else. Because agents-md labels each `AGENTS.md` it adds as `project`, everything downstream handles that file as a project instruction file. It stands in the same place in the context, is framed and announced the same way, and is left out under the same rules.

The plugin's answer is also not final. An organization can prepend a plugin of its own on `prompt.context`. Such a plugin sits above agents-md and has the last word on which files are used.